Mei's mobile app team has a pipeline whose Anthropic access rule covers one workspace. They now want it to cover a staging workspace as well, and her first idea is to overwrite the workspace ID in the configuration.

That edit would move the rule. On `anthropic_federation_rule`, the Anthropic Terraform provider's (public beta) resource for binding an external OIDC identity to Anthropic, `workspace_id` is the workspace to enable the rule in:

```terraform
workspace_id = "wrkspc_01AbCdEfGhJkLmNpQrStUvWx"
```

Changing the value disables the rule in the old workspace. Removing the argument leaves the rule's workspaces as they are, although it is required unless `applies_to_all_workspaces` is `true`. To add workspaces while keeping the first, Mei uses a separate resource, `anthropic_federation_rule_workspace`, and leaves `workspace_id` untouched.